There is no need to wait for Claude to finish drafting before you fix a sentence yourself. Anyone holding edit access can type in the document alongside Claude and other editors, with no manual save, and whoever has it open sees those edits right away. As an alternative to typing directly, describe the revision in the chat; Claude applies it and reports back on what it altered. Both ways of editing are part of Claude Docs.